atlasFindings, the Claude marketplace plugin for eSentire Atlas, has six tools whose names concern tickets:

```
create_ticket
get_ticket
get_ticket_comments
get_ticket_options
list_tickets
update_ticket
```

These are part of the plugin's 19 tools, and acting on tickets across an eSentire Atlas environment is one of the uses that its listing names.